**If I switch a live conversation between Claude Mythos 5.1 and Claude Mythos 5.2, does the reasoning survive in both directions?**

It survives in one direction only. Claude Mythos 5.2 can read the thinking blocks (the model's earlier reasoning in the conversation) that Claude Mythos 5.1 wrote. A conversation that begins on `claude-mythos-5-1` and continues on `claude-mythos-5-2` keeps that reasoning.

Going back loses it. Claude Mythos 5.1 can't read blocks from Claude Mythos 5.2, so the API drops them. You won't get an error for the drop, because the request succeeds, and Claude Mythos 5.1 carries on without the newer model's reasoning. Account for that if you plan a rollback that moves conversations already in progress.